A bioinformatician who writes analysis pipelines with Claude Code keeps switching to a browser to look up fresh manuscripts on the methods he is implementing. He would rather ask about them in the same session as his code.

The bioRxiv integration, which lets Claude search, retrieve and summarize preprints from bioRxiv and medRxiv, installs in Claude Code as a plugin. He first adds the life sciences marketplace and then installs the plugin from it:

```
/plugin marketplace add anthropics/life-sciences
/plugin install biorxiv@life-sciences
```

Next he restarts Claude Code. The last step is to verify that the server is connected:

```
/mcp
```

With the connection confirmed, he can ask Claude Code for recent genomics preprints while he works. Anything it finds there is a preprint, which has had basic screening but no peer review.